Cmd+N starts a new session in the Code tab of Claude Desktop, and Cmd+W closes a session. A session is one conversation with its own chat history. Ctrl+Tab and Ctrl+Shift+Tab switch between sessions, while Cmd+Shift+] goes to the next session and Cmd+Shift+[ goes to the previous one. Cmd+Ctrl+W takes the focused session out of split view. These are the macOS keys; Windows and Linux replace Cmd with Ctrl and Cmd+Ctrl with Ctrl+Alt.